**Checking whether Claude Code is logged in**

A shell script can find out whether Claude Code is signed in from an exit code alone: one CLI command returns 0 for a logged-in state and 1 otherwise. That command is `claude auth status`, and it also prints the authentication details as JSON. A person reading the terminal can ask for friendlier output by adding `--text`:

```bash
claude auth status --text
```